**Q: Is there a separate switch for the Safety Cases API, or does it depend on some other API being enabled first?**

It depends on the Compliance API. The Safety Cases API, which lists, reads, and responds to the Safety Cases that Anthropic sends you, is one part of the Compliance API, so turning on the Compliance API is the first setup step.

That prerequisite applies on all three platforms that offer the Safety Cases API: the Claude API, Claude Platform on AWS, and Claude Models on Google Cloud (Anthropic managed). The Safety Cases API is in beta on each of them. Once the Compliance API is on, the credential step differs by platform: a Console Admin API key on Claude Platform, IAM actions on AWS, and IAM permissions on Google Cloud.